`"created"` and `"deleted"` are two values of the `operation` field on memory versions, the immutable snapshots that Claude Managed Agents memory stores (public beta) write for every mutation. `memories.create` at a new path produces a `"created"` version, and `memories.delete` produces a `"deleted"` one, so a removal is logged like any other change. These Python calls generate one of each:

```python
mem = client.beta.memory_stores.memories.create(
    store.id,
    path="/preferences/formatting.md",
    content="Always use tabs, not spaces.",
)
client.beta.memory_stores.memories.delete(mem.id, memory_store_id=store.id)
```